**Plugins and skills missing from a desktop Code session**

A Code session running on the user's machine in the Claude desktop app may open without plugins synced from claude.ai, without plugins the organization deploys through the app, and without the skills enabled on the user's claude.ai account. Marketplace plugins that Claude Code installs from managed settings continue to load. This is the expected result when `disableSideloadFlags` reaches the device through MDM, OS-level policy or a managed settings file. On Claude Desktop versions earlier than v1.37937.0, the session failed to start under the same conditions.